Halfway through gathering data for a family's review, an advisor remarks that some accounts also sit on another system. Later, two systems show the family at wildly different totals. The alts-brief skill in Anthropic's Claude for Financial Advisors plugin covers both moments. Its book-of-record check, where Claude asks which platform to trust for the liquid book and IPS target, isn't one-time: a system mentioned on the fly mid-gathering counts too, and Claude asks again before merging it in. If two systems were pulled anyway and return the same household at figures orders of magnitude apart, Claude follows the Magnitude-Conflict Convention. It names the conflict and excludes the outlier's figures from every table and total, rather than quoting them as evidence.